**Keeping one model for the contracts work and another for everything else**

Helen, a procurement officer, prefers one model for comparing supplier quotes and a different one for quick everyday questions. She has a sticky note reminding her to switch before each supplier task.

Her organization deploys Claude Desktop with its own model provider, and in that setup a Cowork project remembers the model picked in it. A Cowork project is a bundle of folders, instructions, links and memory for one recurring area of work.

Helen picks her preferred model once inside her supplier project. After that, tasks that she starts on the project's page start on that model. The choice doesn't spill over: her other tasks and chats keep their own model. For the remembered model to apply, she starts supplier tasks from the project's page.